**Q: What's the "unified Claude experience"? Do we have to flip the Cowork cloud switch first, and can every Enterprise org get it?**

On Enterprise plans, the unified Claude experience brings Chat and Claude Cowork together, and it reaches the web, desktop, and mobile. It doesn't need the "Cowork in the cloud" setting, the off-by-default option an Owner otherwise turns on to make Cowork available on web and mobile.

Not every organization can use it. The unified experience is not yet available to organizations with zero data retention, the HIPAA-ready configuration, or customer-managed encryption keys. The Help Center has a setup article for checking availability and seeing how admins manage it.